Three kinds of visitors reach the authorization endpoint of a sheet music library's connector: members with a live session, people who picked **Continue with Claude**, and people who picked **Use a different login**. The developer needs one routing rule.

For signing up with Claude, a Beta Service that can change, the server saves Claude's authorization request and then takes the first case that fits. A person already logged in to the library goes directly to the permission screen, although the server can treat them as logged out instead. Next, a request with `idp_hint=claude` means sending the sign-in request to `auth.claude.com` right away, or showing the optional Continue with Claude page first. Everyone else sees the login page. There, clicking the Claude button leads to the sign-in request, while any other login skips to the permission screen.